**I'm new to this space. What was Qodo actually trying to fix when it built its code tools on Claude?**

Avishay Bikowsky, Product Manager at Qodo, put it this way in Anthropic's customer story: "The core goal was to eliminate the speed-quality tradeoff in software development." He explained that as agentic coding tools became increasingly popular, Qodo saw a growing risk that much of the code they produced wasn't being properly reviewed, tested or aligned with architectural standards. In his words, Qodo wasn't "just looking to accelerate development"; it wanted AI to help teams move fast and also ship "reliable, production-grade software."